**A 400 error after locking down the network**

A developer building a lab-data plotting assistant had an agent setup that preinstalled `numpy`. After he restricted its network access, the create request began to fail with a 400 error.

The cause is a rule in Claude Managed Agents (beta). A cloud environment, which configures the agent's sandbox, may list `packages` to install. When it also uses `limited` networking, `allow_package_managers` inside `networking` has to be `true`, or the API rejects the request. The flag defaults to `false`, and listing the registry hosts in `allowed_hosts` does not replace it.

The corrected Python call:

```python
environment = client.beta.environments.create(
    name="lab-plots",
    config={
        "type": "cloud",
        "packages": {"pip": ["numpy"]},
        "networking": {"type": "limited", "allow_package_managers": True},
    },
)
```